The log on screen looks healthy, but a developer at a beekeeping-supplies cooperative notices that it names the version he's trying to leave. He can't tell whether it describes the current attempt.

It doesn't. In a Kubernetes rollback of self-hosted Claude Managed Agents, the right migration log shows the old release's number after `binary:`. If the new release's number is there, run the command again (`$server` is the server Deployment's name):

```bash
kubectl -n cma-server logs job/$server-migrate
```

Read it while Helm is still waiting, because a failed migration's log disappears. After missing it, repeat the server chart deployment from the old archive's top directory and watch again:

```bash
helm upgrade cma-server kubernetes/server/chart --namespace cma-server -f cma-server-values.yaml --wait
```

The log matters because `cannot downgrade` in it means restoring a database backup.